**Code review: waiting for a Claude Enterprise plugin version to go live**

The Python SDK script below uses the Plugins API after an administrator saves a new plugin version in claude.ai. It loops until every organization-owned plugin serves its newest version.

```python
client = anthropic.Anthropic()

while True:
    plugins = client.organization.plugins.list(owner_type="organization", limit=20)
    if all(p.latest_version_id == p.served_version_id for p in plugins):
        break
    time.sleep(30)
```

**Blocking: the loop may never end.** `latest_version_id` points to the newest version and `served_version_id` to the one members get. With content scanning on, a version saved in claude.ai or stored by a Git synchronization might wait for its scan. It is stored, the served version stays as it was, and the pointers differ. On an unpinned organization-owned plugin, a version from those routes that does not wait is served at once. A claude.ai save can wait on a pinned plugin too.

While scanning is on, the waiting version is served only once its `content_scan` reads `completed` with `pass` or `warn`, and normally nobody has to choose it then. A failed scan, or an upload that cancels the wait, can mean that it is never served. Do not poll for matching pointers.

**Author's proposal: watch the plugin's `content_scan` or `updated_at` instead.** Neither works. The plugin-level `content_scan` does not describe a waiting version, and storing that version might leave `updated_at` unchanged.

**Requested change.** Read the version itself, normally the newest, with `GET /v1/organizations/plugins/{plugin_id}/versions/{version}`, and report its own `content_scan`.